**The terminal scrolled past and I'm unsure whether the EFS setup file actually finished. What text am I looking for?**

That depends on the tool you used to run the Enterprise Frontier Safeguards (EFS, in beta) setup file for customer-owned storage on Amazon S3. A successful CloudFormation deploy prints this, along with your stack's name:

```text
Successfully created/updated stack
```

A successful Terraform apply ends with this:

```text
Apply complete!
```

Terraform then lists its outputs, among them the bucket's name, its region, and the KMS key's ARN. If the deploy or apply fails, consult the troubleshooting guide for customer-owned storage.